An IT department asked to schedule an export should be able to act on the request without a follow-up call. That requires the request to spell out each field with its type and unit, the file format and encoding, how files are named, where they land, how often they arrive, and how late or corrected records are handled. The `custom-connector` skill in Anthropic's Claude for Manufacturing plugin sets this standard for its Tier 7 export specification, which is intended to go to the customer's IT unchanged.